**Strict sandbox mode in the `/sandbox` command**

**Strict sandbox mode** is an option on the **Overrides** tab of the `/sandbox` command in Claude Code. Selecting it turns off unsandboxed retries, the retries in which Claude reruns a command outside the sandbox with the `dangerouslyDisableSandbox` parameter, such as after the sandbox blocked it. The matching settings key is `sandbox.allowUnsandboxedCommands`, which allows those retries at its default of `true`.